A platform engineer is adding a production deploy tool to an internal operations agent, and deploys must not run unchecked. Her first draft places the deploy code and its token inside the container where the agent also executes shell commands, since that is the quickest thing to wire up.

For a self-hosted sandbox in Claude Managed Agents (beta), this layout undermines the control she wants. A permission policy determines whether the model's call to a tool runs. Code on the same host, including the agent's `bash` commands, can bypass it by reaching the custom tool's code or credentials directly.

The fix is placement. Any custom tool that needs the `always_ask` or `auto` permission policy should be served from a process that is out of the sandbox's reach. She moves the deploy code and its token into such a process, so a shell command can no longer touch them.